The prerequisites for Agent Skills through the API number two. First come credentials, which may be for the Claude API itself or for a cloud platform that offers Skills. Second is the code execution tool, which the request must include in its `tools` array. A Skill is an organized folder of instructions, scripts, and resources for Claude, and it runs in the code execution environment. A Python Messages API call declares the tool as follows:

```python
tools=[{"type": "code_execution_20250825", "name": "code_execution"}],
```